**Q: Our team mostly wants to look at reliability numbers in Rootly. I'm new to this, and I'd rather the AI agent not change anything. Is there a way to set it up like that?**

There is. The Rootly MCP server, which connects AI agents such as Claude to the Rootly incident management platform, has an optional read-only mode. Rootly's listing in the Claude marketplace describes that mode as meant for analytics-focused teams, which matches a group that wants to study reliability metrics without making changes. Because it is optional, read-only mode is something a team chooses. The listing also mentions two tool profiles for the server, called full and slim, as a further supported option alongside read-only mode.